**Modeling a Claude Managed Agents session as a state machine. What states do the events report?**

Four session status events cover it:

- `session.status_running`: the agent is actively doing work.
- `session.status_idle`: the agent has stopped and awaits input. Its `stop_reason` gives more information about why.
- `session.status_rescheduled`: a retryable error occurred, and the session is (re)scheduling, ready for the orchestration system to pick up.
- `session.status_terminated`: the session has ended and is irreversibly unusable.

Treat `session.status_terminated` as the final state, but don't name that state "failed". The event is sent on completion as well as on error, so it does not tell you on its own whether the work succeeded.